**Claude Design**

Claude Design is Anthropic's option for frontend design work done outside the Claude API. It provides a canvas and design tools, and within them Claude generates designs and iterates on them interactively. This differs from the API route, in which a developer steers frontend output by adding design guidance to a system prompt. A getting-started article is at https://support.claude.com/en/articles/14604416-get-started-with-claude-design.